**Q: I have `skipAutoPermissionPrompt` in my Claude Code config from a while back and always assumed it was still doing its job. Is it?**

That depends on your version. In Claude Code v2.1.353 and later, `skipAutoPermissionPrompt` does nothing, so on those versions the line in your config has no effect. The key is a permission setting scoped to user settings (`~/.claude/settings.json`) or the managed settings an organization deploys.

Don't confuse it with the similarly named `skipDangerousModePermissionPrompt`. That is a different key, which skips the confirmation dialog before bypassPermissions mode and goes in user, local, or managed settings.